A fitness-plan generator is migrating from the Claude API to Claude Platform on AWS. Today, when Claude Mythos 5.1 declines a request, the SDK hands it to a backup model automatically, and the developer needs to know whether that arrangement survives the move.

The handover comes from client-side fallback, SDK middleware that resends a refused request to the next model in a list. It exists on Claude Platform on AWS, in beta on the Messages API, but no Claude Mythos model is listed for it there.

The nine supported models on Claude Platform on AWS are Claude Fable 5.2, Fable 5.1, Fable 5, Opus 5.6, Opus 5.5, Opus 5, Sonnet 5.6, Sonnet 5.5, and Haiku 5.5. To keep using the middleware after migrating, the developer builds on one of those nine instead of Claude Mythos 5.1.